**A plugin hook that no longer blocks anything**

If a hook in a marketplace plugin stops working in Claude Desktop on 3P, Claude may be able to carry out the very actions that the hook exists to block. One cause is that a file the hook needs was installed as a placeholder rather than with its real contents. A "Some plugin files couldn’t load" warning may appear on the **Plugins** page. Placeholders of this kind are what Claude Desktop installs for any plugin file that the marketplace repository keeps in Git Large File Storage (LFS).